**A blocked tool call on a Windows workstation**

Yuki joined a team whose repository configures Claude Code to run a check before shell commands. On her Windows workstation, Claude's command doesn't go through, and the transcript message includes this text:

```text
blocking because Git Bash wasn't found
```

She wonders whether the check judged the command unsafe.

The check is a hook, a user-defined shell command that Claude Code runs at a point in its lifecycle, here before a tool executes. This wording in a hook error message carries three pieces of information. The machine is running Windows, Claude Code didn't find Git Bash, and the hook that failed or timed out blocked the tool call. The block therefore comes from a hook that failed or timed out, so Yuki should treat it as a Windows setup issue involving Git Bash and not as a verdict on the command.